# How to show a tool's arguments on screen while Claude is still writing them

A support console built on the Claude API can print an order lookup's arguments as they form. In TypeScript this takes a Zod-typed tool and a streaming tool runner, the `@anthropic-ai/sdk` helper under `client.beta.messages` that executes tools between model turns.

**Step 1: define the tool.** Import `betaZodTool` from `@anthropic-ai/sdk/helpers/beta/zod` and give it `name`, `description`, `inputSchema` and an async `run`. With SDK 0.136.0 or later, `eager_input_streaming: true` goes in the same options object.

**Step 2: create the runner with `stream: true` and nest two loops.** The outer loop produces one stream per runner iteration, and the inner loop produces that iteration's events.

```typescript
import Anthropic from "@anthropic-ai/sdk";
import { betaZodTool } from "@anthropic-ai/sdk/helpers/beta/zod";
import { z } from "zod";

const client = new Anthropic();

const lookupOrder = betaZodTool({
  name: "lookup_order",
  description: "Get the shipping status of an order",
  inputSchema: z.object({
    orderId: z.string().describe("Order number, e.g., A-1042"),
  }),
  run: async ({ orderId }) => `Order ${orderId} has shipped`,
  eager_input_streaming: true,
});

const runner = client.beta.messages.toolRunner({
  model: "claude-opus-5-6",
  max_tokens: 64000,
  tools: [lookupOrder],
  messages: [{ role: "user", content: "Where is order A-1042?" }],
  stream: true,
});

for await (const messageStream of runner) {
  for await (const event of messageStream) {
    if (event.type !== "content_block_delta") continue;
    if (event.delta.type === "text_delta") process.stdout.write(event.delta.text);
    if (event.delta.type === "input_json_delta") process.stdout.write(event.delta.partial_json);
  }
}
```

**Step 3: read the right field.** Prose comes as `text_delta` in `event.delta.text`. Pieces of tool input come as `input_json_delta` in `event.delta.partial_json`, immediately, because the eager flag is on. Without the flag they arrive in one burst at the end.

**Step 4: leave parsing to the SDK.** It parses each tool input once the content block closes. The runner then checks the input against the Zod schema and never calls `run()` on input that fails. JSON that cannot be parsed at all rejects the `for await` iteration, so production code wraps these loops in `try`/`catch` and also checks each turn's `stop_reason`.